**Is there an official sandbox I'm supposed to use for MCP code mode? I assumed the runtimes that MCP names were the approved ones.**

They aren't an approved list. For programmatic tool calling (code mode), where the model writes code that calls MCP tools from inside a sandbox, MCP's client best practices name Deno, `isolated-vm`, Monty, pctx and Wasmtime as examples, not endorsements. You have to judge whether each one is mature enough for your use case; Monty is marked experimental and pctx early-stage.

Three questions decide the choice: which language you want the model to write, which language your host application is built in, and how much isolation you need.